A print shop owner named Theo looks at his ranked prospects and is puzzled. A company that looks like his ideal customer sits below one that matches a little less well but just opened a second location. He wonders why a near-perfect match isn't on top.

The answer is in how the lead-finder skill in Anthropic's Small Business plugin weights its score. Fit, meaning how well a company matches the customer profile, counts for 40%. Signal, meaning evidence that something is happening at the company right now, also counts for 40%. Reachability of the decision-maker makes up the last 20%.

The skill's scoring guide says the equal weighting is deliberate. Its reasoning is that "a good-fit company with nothing happening is a cold call, and cold calls are what the owner was already doing badly." Theo's ideal customer has no trigger, so it falls behind the one that is expanding.